Three features of a public library's catalog software write the first words of the model's reply themselves: one to get JSON records, one to get a table of reading lists, and one to skip chatty introductions. On Claude Opus 5.6, all three return a 400 error, because that final `assistant` message is a prefill, and only Claude 4.5 and earlier models accept one.

The first move is identical for each feature: end `messages` with a `user` message. The goal decides the rest.

- **Catalog records:** use structured outputs, which make the response follow a JSON schema.
- **Reading-list table:** describe the format in the system prompt, the Messages API request's `system` field.
- **No introduction:** ask in the system prompt for a direct answer.

For the last two, check the response's text in code, since a system prompt instruction doesn't guarantee how the response starts.